Once the tools that Claude requested have finished running, Claude still has not seen their output and cannot yet give the user a complete response. To close that gap on Amazon Bedrock, a developer wraps all of the tool result parts in one user message and makes another request. That request carries the entire conversation so far, not only the new results, and it repeats the tool schemas supplied originally. This return trip, known as sending tool results, is the final step of the tool use workflow.